Fetching a Zoom AI Companion summary works only after the meeting has ended and its summary has been generated, with Meeting Summary turned on in account settings and a Server-to-Server OAuth app holding admin scopes. The partner-built Zoom plugin for Claude then sends a bearer-token request, where `encodedUUID` is the URL-encoded meeting UUID:

```javascript
const response = await fetch(
  `https://api.zoom.us/v2/meetings/${encodedUUID}/meeting_summary`,
  {
    headers: { 'Authorization': `Bearer ${accessToken}` }
  }
);
```

That request targets `GET /v2/meetings/{meetingUUID}/meeting_summary`.